Three fast tests serve as a preflight for a Zoom Meeting SDK Web Client View integration: see whether init/auth succeeds ahead of any attempt to join or start, see whether join/start runs through once on the target platform with no stale state, and see whether the audio, video and share controls respond to the expected events. The preflight runbook in the Zoom plugin, part of Anthropic's knowledge-work-plugins GitHub repository, calls these tests its "Quick Probes".